`mcpFileUploadsEnabled` is the setting that lets Claude send files out through managed MCP servers in Claude Desktop on third-party inference. With the value `true`, Claude can attach files to emails and drafts in Gmail and upload files to Google Drive. The Gmail and Drive capability needs Claude Desktop 20.10192.0 or later. The setting reaches beyond Google: it also lets Claude send files to the organization's other managed servers.